**Blocked by a company rule**

Devon, a data scientist, writes a valid request to create a Workspace for a forecasting project. The name is fine and the JSON parses, yet the Claude API answers with status 400. He starts removing fields one at a time to find the culprit.

Reading the response is faster. Create Workspace (`POST /v1/organizations/workspaces`) returns the code `workspace_policy_violation`, found in `error.details.error_code`, when a request breaks the organization's Workspace Policy. The error's message says which rule was broken.

With the rule named, Devon has two routes. He can change his request so that it satisfies the rule, or he can take the message to an organization admin, who can see the Workspace Policy and change it in the Console.